# Code review: storing a token for the self-hosted Agent Proxy on a VM

A teammate proposed writing the bare token straight into the file that the self-hosted Agent Proxy reads for a secret reference, a credential whose value stays with the proxy instead of claude.ai. I'm asking for the documented Linux VM script instead, saved as `/usr/local/sbin/save-agent-proxy-secret`, owned by root at mode 755:

```bash
#!/bin/bash
set -eu
umask 077
DIR=/etc/agent-proxy/secrets
[ -t 0 ] || { echo 'Run this in a terminal' >&2; exit 1; }
install -d -m 755 "$DIR"
read -rs -p 'Token: ' TOKEN
echo
[ -n "$TOKEN" ] || { echo 'No token entered' >&2; exit 1; }
TMP=$(mktemp -p "$DIR")
trap 'rm -f "$TMP"' EXIT
printf 'Bearer %s' "$TOKEN" > "$TMP"
chown agent-proxy:agent-proxy "$TMP"
mv "$TMP" "$DIR/example-api-token"
echo Saved
```

**The prefix.** For a bearer token, the stored value is the entire header value. A bare token is wrong, which is why `printf 'Bearer %s'` puts `Bearer ` in front.

**The write.** The script fills a temp file created under `umask 077`, hands it to `agent-proxy:agent-proxy`, and only then runs `mv`. Because the file is replaced in a single step, the proxy reads only a whole value.

**The input.** `[ -t 0 ]` rejects anything other than a terminal, `read -rs` reads silently, and an empty token ends the script.

**Running it.** The usual call is `sudo /usr/local/sbin/save-agent-proxy-secret`, on the proxy's VM and in your own terminal, entering the token only at the prompt. Please add one check to the runbook: when `sudo -l` shows `log_input`, `log_ttyin`, or `LOG_INPUT`, `sudo` is able to record the token. In that situation, sign in as root without `sudo` and run the script on its own. Success prints `Saved`.